`container.id`, once extracted from a Claude API response and passed to subsequent requests, lets those requests reuse the same code execution container. The container is the isolated sandbox where Claude's code runs, and it persists for 30 days. Reuse maintains files. Python variables are maintained too when programmatic tool calling is in use, the feature in which Claude composes tool calls into a script that runs in the container.